Manual extended thinking means setting `thinking.type` to "enabled" and supplying `budget_tokens`. Its status depends on the Claude model. Earlier models use it, Claude Opus 4.6 and Claude Sonnet 4.6 treat it as deprecated, and later models do not accept it at all. That last group includes Claude Fable 5.2, Claude Opus 5.6, Claude Sonnet 5.6 and Claude Haiku 5.5, which use adaptive thinking, steered by the effort parameter.